**`stop_reason` inside advisor payloads**

`stop_reason` is the field that both successful payloads of the Claude API's advisor tool (beta) share. In the `content` of an `advisor_tool_result` block, it sits beside `text` in the plaintext `advisor_result` and beside `encrypted_content` in the encrypted `advisor_redacted_result`. When the advisor model reaches the `max_tokens` cap set on the tool definition, the result carries `stop_reason: "max_tokens"`. The failure payload, `advisor_tool_result_error`, has no `stop_reason`; it carries `error_code` in its place.